**Troubleshooting: every point from Claude drifts toward the bottom right after a model change (Python)**

*Symptom.* A pipeline sends 1920x1080 dashboard images to the Claude API and converts the returned pixel coordinates to relative values in [0, 1]. After a move from a standard-tier model to a high-resolution-tier model, no error appears, yet the image center at (960, 540) now maps to about (1266, 712).

*The conversion code.*

```python
import math


def resized_size(width, height, max_edge=1568, max_tokens=1568):
    def fits(w, h):
        return (
            math.ceil(w / 28) * 28 <= max_edge
            and math.ceil(h / 28) * 28 <= max_edge
            and math.ceil(w / 28) * math.ceil(h / 28) <= max_tokens
        )

    if fits(width, height):
        return (width, height)
    if height > width:
        resized_h, resized_w = resized_size(height, width, max_edge, max_tokens)
        return (resized_w, resized_h)
    aspect_ratio = width / height
    lo, hi = 1, width
    while lo + 1 < hi:
        mid = (lo + hi) // 2
        if fits(mid, max(round(mid / aspect_ratio), 1)):
            lo = mid
        else:
            hi = mid
    return (lo, max(round(lo / aspect_ratio), 1))


def to_relative_coordinates(
    x, y, original_width, original_height, max_edge=1568, max_tokens=1568
):
    resized_w, resized_h = resized_size(
        original_width, original_height, max_edge, max_tokens
    )
    return (x / resized_w, y / resized_h)
```

*Cause.* The functions are correct, but the call still relies on the defaults, `max_edge=1568` and `max_tokens=1568`, which describe the standard resolution tier. Under those limits the image would shrink to 1456x819. The high-resolution tier accepts 1920x1080 unchanged, so the code divides by dimensions the model never saw. Limits from the wrong tier shift all coordinates without any warning.

*Fix.* Pass the uploaded image's dimensions along with the limits of the model that was called:

```python
to_relative_coordinates(960, 540, 1920, 1080, max_edge=2576, max_tokens=4784)
# (0.5, 0.5)
```

*What to rule out.* Padding is not the culprit. Claude pads only the bottom and right edges, which leaves the origin at the top-left corner. One linear scale on each axis is the whole conversion, and adding an offset to compensate for the drift would hide the real mistake.